The GitHub identity token and the Anthropic access token are the two tokens in Workload Identity Federation (WIF) for GitHub Actions. The identity token is a signed JSON Web Token (JWT) that a workflow run requests from GitHub's hosted issuer, `https://token.actions.githubusercontent.com`. The workflow exchanges it for the second token, a short-lived access token from Anthropic. CI jobs use the Anthropic access token when they call the Claude API.